**Q: We run Claude through cloud platforms, Bedrock today and maybe Vertex or Foundry later. I figured the C# platform clients all come in the main Anthropic package. Do they?**

No. The platform clients for Anthropic's official C# SDK ship as separate NuGet packages, so you add the package for the platform you target. Each client has its own namespace:

| Namespace | Client class |
|---|---|
| `Anthropic.Bedrock` | `AnthropicBedrockMantleClient` |
| `Anthropic.Vertex` | `AnthropicVertexClient` |
| `Anthropic.Foundry` | `AnthropicFoundryClient` |
| `Anthropic.Aws` | `AnthropicAwsClient` |

Note that the Bedrock class name includes `Mantle`. Also keep `Anthropic.Bedrock` and `Anthropic.Aws` straight, since they are two namespaces with two different clients. The general `AnthropicClient` is in the root `Anthropic` namespace.